**Design note: placing the retry worker for fallback credit**

Our service calls the Claude API and uses fallback credit, a beta feature. When a request is refused and the refusal includes a credit token, a worker retries on another model and presents the token, which avoids paying to cache the conversation twice. This note records where the worker runs and what it logs.

*Workspace.* The worker sends each retry from the workspace that received the refusal. A shared worker in a separate workspace would draw the 400 error `fallback_credit_token: does not belong to this workspace`.

*Platform.* We also considered moving refused traffic to a second platform. A token doesn't survive that move: the API answers with a 400, `fallback_credit_token: was issued on a different platform`. The worker therefore stays on the issuing platform when it wants the credit and strips the token whenever it crosses to another one.

*Network.* The worker won't run inside a sandbox with limited networking. A retry that code sends from such an environment is rejected with the 400 `fallback_credit_token: cannot be redeemed from a sandbox with restricted network access; retry without it`. Any sandboxed job that must retry does so with no token attached.

*Logging.* For every refusal and retry pair, we record both request bodies and both `anthropic-beta` headers so that a mismatch can be diagnosed. The comparison normalizes key order and whitespace, because the API's match disregards them. We also store the request ID of the refusal and the request ID of the retry, which are the two values to send when asking support for help.